# Support reply: "Why don't your logs show our agent's name?"

*A customer runs agents in Claude Managed Agents that call your MCP server. The agents authenticate with workload authorization grants (beta, available by request): short-lived JWTs that Anthropic signs and sends to your OAuth token endpoint. The customer noticed blank names and an unexpected agent ID.*

Hello,

The name column comes from the `nickname` claim. Your side supplies that value, Anthropic doesn't, and a grant might arrive without it. When it's present, it's cut to 64 characters, so long names look shortened. We display it but never authorize on it.

Two other values also come from you. `scope` carries the scope configured on your credential, if you set one. `aud_tenant` carries the identifier that we gave your account, provided that the credential includes it.

The ID in your outcome evaluation calls is expected. `agent_id` normally names the agent that makes the call, for example `agent_011CYm1BLqPXpQRk5khsSXrs`. For an outcome evaluation or an inline agent, Anthropic fills it with the ID of the session's agent instead. The `sub` claim is assembled from `tenant` and `agent_id`.

To help you trace a call, we can share these Anthropic-set values:

- **`iss`:** your issuer URL, such as `https://identity.anthropic.com/issuers/iss_abcdefghijklmnopqrstuv`.
- **`tenant`:** the final ID of that URL, here `iss_abcdefghijklmnopqrstuv`. It's opaque, so we read no meaning into it.
- **`workspace`:** the ID of the workspace in which the session ran, such as `wrkspc_01JwQvzr7rXLA5AGx3HKfFUJ`.
- **`platform`:** `managed_agents`.

If you want only some agents to reach us, we can narrow your policy by `workspace` or `agent_id`.

Best regards,
Integrations support